**True or false: four beliefs about the `fallbacks` parameter**

These statements concern server-side fallback, a Claude Platform beta enabled with `server-side-fallback-2026-07-01`, in which the API reruns a refused request on another model.

**"Any Claude model can serve as the fallback."** False. Each model has its own list of permitted targets in the field `allowed_fallback_models`. To see it, retrieve the model with `GET /v1/models/{model}` and include the `server-side-fallback` beta on that call. Some models, such as Claude Haiku 5.5, have no fallback models at all.

**"The parameter works wherever Claude requests can be sent."** False. Both batch requests and Microsoft Foundry requests reject `fallbacks` with a 400 `invalid_request_error`. A refusal in either place must be retried without the parameter.

**"An error about Azure AI Foundry doesn't apply to a Microsoft Foundry deployment."** False. The message reads:

```text
The `fallbacks` parameter is not supported for Azure AI Foundry requests.
```

It uses a different name for the same platform. Since Microsoft Foundry doesn't offer server-side fallback, the options there are client-side fallback or a retry that you write yourself.

**"When a batch is rejected, the error tells you which request set the field."** True. A rejection might look like this:

```text
requests[17] (custom_id='review-0452'): The `fallbacks` parameter is not supported for batch requests.
```

The number in brackets is the request's position in the batch, and `review-0452` is its `custom_id`. Either value leads to the request that needs `fallbacks` removed.